Reviewing transcripts and reports from employee interviews is one of the things users can do in Claude with Ontora connected. Two of the connector's tools have export in their names, `export_transcript_markdown` and `export_report_markdown`. Alongside them, Ontora's Claude marketplace page lists `get_transcript_page`, `get_report_outline` and `get_report_section`, plus the results tools `get_question_results`, `aggregate_facts` and `query_campaign`.